**Q: Every integration I've inherited died one day without anyone noticing. Does the Claude for Manufacturing plugin warn you up front about how its custom connectors fail?**

That is the last step of the custom-connector skill's workflow. Step 12 tells Claude to explain how the connector will break while the customer is still paying attention. The list covers token expiry and the renewal path, vendor API changes that arrive without warning, rate limits, schema drift at Tier 4 (a read-only database view), and task limits at Tier 5 (a Zapier bridge). The principle behind it, in the skill's words: "A connector that fails silently is worse than no connector."